**Why a bare "ok" does not unlock the draft**

Replying with a blank "ok" to the research on a cease-and-desist recipient is treated as worse than giving no confirmation. In that case Claude is instructed to push back and ask whether the counterparty's size, prior litigation, counsel or relationship changes the calculus. Drafting waits until the user has actually engaged with the findings. The rule governs the counterparty diligence block in the send mode of `/ip-legal:cease-desist`, a skill in Anthropic's ip-legal plugin.